Platform engineers, product engineers, infrastructure engineers and the teams responsible for what runs in production often ship changes in code that someone else wrote. Anthropic, with Tenex, built a 90-minute product experience around Claude Code for that audience, the Virtual Claude Code Workshop, which runs for 1.5 hours.